A two-person advisory practice drafts a newsletter for clients and wants to know what a review of it would be measured against. Anthropic's Claude for Financial Advisors plugin has a compliance skill, and that skill includes a reference file titled "SEC Compliance Checklist for Client-Facing Content" (`sec-compliance-checklist.md`).

Its later sections, numbered 5 through 9, cover language red flags, a library of typical disclosures, books and records under Rule 204-2, broker-dealer rules, and a verdict rubric that grades findings as Fail, Flag or Note.

The checklist describes itself as a snapshot of the rules as of July 2026. For a high-stakes review, it tells the user to verify against current SEC guidance, naming the sec.gov Marketing Rule FAQ and the Division of Examinations Risk Alerts.